**Q: Hi! I'm building a little project-manager agent on the Claude Agent SDK. People check in, vanish for ages, then come back expecting it to remember everything. Leaving a container running through all that silence seems wasteful. Is there a middle ground?**

There is, and it's called the hybrid session pattern. You use ephemeral containers that load their state at startup from a `SessionStore`, an adapter that mirrors session transcripts to durable storage, and persist updates back to it. The container spins down during idle periods and spins up again when the user returns.

Hybrid hosting is best for sessions that span many interactions but sit idle between them. Besides a personal project manager with intermittent check-ins, it fits deep research that pauses and resumes over hours, and a customer support agent that loads ticket history across interactions.